# Per-user token usage for Claude Enterprise organizations

The Claude API endpoint Get Per-User Token Usage, `GET /v1/organizations/analytics/user_usage_report`, answers one question: which people in an organization consume the most tokens over a date range. It is open to organizations on a Claude Enterprise plan, and the calling API key needs the `read:analytics` scope.

Results arrive as a ranking. The `order_by` parameter names the metric to rank on, which can be `total_tokens`, `output_tokens`, `requests` or `uncached_input_tokens`, and `order` sets the direction to `desc` or `asc`. With neither parameter set, users are sorted by `total_tokens` in descending order, so the heaviest consumer comes first.

Time can be split into buckets with the optional `bucket_width` parameter. Without it, each row covers the entire requested range, and both ends of that range, `starting_at` and `ending_at`, are rounded down to the hour. A request starting at 09:40 therefore aggregates from 09:00.

The report counts only usage that belongs to a user account. Code Review usage has no user account, and neither does usage of Claude Tag (Claude in Slack) inside Slack channels, so both are absent. One-to-one direct messages with Claude Tag do appear, under the product `claude-tag`, but only for members who have connected a Claude account. For a complete picture by product, call `GET /v1/organizations/analytics/usage_report` with `group_by[]=product`.

This endpoint is marked legacy: it belongs to the older set of Claude Enterprise usage and cost reports. A new integration should be built on `GET /v1/organizations/analytics/usage` in the Usage and Cost Analytics API.